AWS SigV4 signing is how a curl request to List Deployment Runs, the beta Managed Agents endpoint for listing deployment runs, authenticates on Claude Platform on AWS. No Anthropic API key is sent. The `--aws-sigv4` option names the region and `aws-external-anthropic`, `--user` carries the access key ID and secret access key, and the `x-amz-security-token` header carries the session token.

```bash
curl https://aws-external-anthropic.$AWS_REGION.api.aws/v1/deployment_runs \
    -H 'anthropic-version: 2026-10-21' \
    -H 'anthropic-beta: managed-agents-2026-04-01' \
    --aws-sigv4 "aws:amz:$AWS_REGION:aws-external-anthropic" \
    --user "$AWS_ACCESS_KEY_ID:$AWS_SECRET_ACCESS_KEY" \
    -H "x-amz-security-token: $AWS_SESSION_TOKEN" \
    -H "anthropic-workspace-id: $ANTHROPIC_AWS_WORKSPACE_ID"
```